Tomás, a freelance integrator, is setting up the permissions of a client's Zoom app. Its transcription bot will need a token that vouches for a Zoom user when it joins calls, and he wants to request the right permission the first time.

The Zoom plugin's Meeting SDK bot authentication guide, in Anthropic's knowledge-work-plugins repository, lists one OAuth scope per token type. A ZAK (Zoom Access Key), the short-lived credential that authenticates the bot as a specific Zoom user, requires `user:read:zak`. An OBF (On-Behalf-Of) token, which ties the bot to a user present in a particular meeting, requires `user:read:token`.

Both start from an OAuth access token. For OBF, the guide then shows this request:

```bash
curl -X GET "https://api.zoom.us/v2/users/me/token?type=onbehalf&meeting_id={meeting_id}" \
  -H "Authorization: Bearer {access_token}"
```

Since `zak` and `obfToken` are mutually exclusive in a join, the token Tomás chooses determines the scope that join depends on.